# Audit Notes: Three Agent Skills With Nothing to Go On

These notes cover a manual audit of three Agent Skills on Claude Platform. A Skill declares a `name` and a `description` in the YAML frontmatter of its `SKILL.md` file.

| `name` | `description` as found |
|---|---|
| `documents` | `Helps with documents` |
| `data` | `Processes data` |
| `utils` | `Does stuff with files` |

**Why the audit looks here.** Every Skill gets one description, and Claude relies on it to select the right Skill from a pool that can run to 100+ entries. It must say enough for Claude to determine when the Skill applies. How the work is done belongs further down in `SKILL.md`.

**Finding 1: the names say little.** `documents` and `data` are overly generic, as `files` would be. `utils` is vague, in the same group as `helper` and `tools`. Replacements should share one pattern, since inconsistent patterns within a collection are also a pitfall.

**Finding 2: the `documents` Skill really handles PDFs.** `Helps with documents` is too vague. Replace it with Anthropic's effective PDF Processing example:

```yaml
description: Extract text and tables from PDF files, fill forms, merge documents. Use when working with PDF files or when the user mentions PDFs, forms, or document extraction.
```

**Finding 3: the `data` Skill really analyzes Excel workbooks.** `Processes data` names no concrete action and no trigger. This version supplies both:

```yaml
description: Analyze Excel spreadsheets, create pivot tables, generate charts. Use when analyzing Excel files, spreadsheets, tabular data, or .xlsx files.
```

**Finding 4: `Does stuff with files` is equally vague.** Its owner needs to list the actual operations and the situations that call for them before a rewrite is possible.